Tom has a renewal call tomorrow and wants Claude Cowork to write his briefing, but the ready-made sales add-on a friend recommended isn't available to him. His company's admin manages plugins and hasn't made it available yet. He doesn't need to wait. The Sales plugin, which ships the `/call-prep` skill, is optional for call prep in Claude Cowork. When an admin manages plugins and Sales isn't available, Tom skips that step and writes a plain prompt instead. He names his sources, such as the Salesforce record, recent transcripts and the mutual action plan, and asks for where the deal is, what the buyer cares about, the asks to make and the likely objections with responses. That prompt works without the plugin.